**Reference card: where a plugin ID comes from, by publisher**

Adding a plugin to a Claude Tag Bundle, the object that loads plugins into Claude's Slack sessions, requires the plugin's ID. These IDs begin with `plugin_`. The Claude Tag API is in beta and is limited to Claude Enterprise organizations.

**Two sets of endpoints are involved.** The Plugins API deals with plugins themselves: it uploads them, changes their contents, and lists the ones that belong to your organization. The Bundle plugins endpoints deal with one Bundle's list, which they read or replace.

**Published by your organization**

- List plugins with the Plugins API and filter by `owner_type=organization`.
- Take the value of `id` from the plugin you want.
- Your Enterprise Admin API key, stored in `ANTHROPIC_API_KEY`, needs `read:plugins` for this lookup.

**Published by Anthropic**

The Plugins API doesn't list these plugins, so the ID has to be found by comparison.

- Pick a Bundle that should run the plugin, and note its `capp_` ID.
- Read that Bundle's plugins, which needs `read:claude_tag`.
- Add the plugin to the Bundle in claude.ai.
- Read the Bundle's plugins a second time. The entry that wasn't there before is the ID.
- Reuse the ID with other Bundles as needed.

**After the lookup**

Changing a Bundle's plugins through the API needs `write:claude_tag`, and the Claude Tag API prerequisites apply to all of the Bundle calls. A correct ID can still be rejected, because the API refuses any plugin that doesn't meet the conditions for adding plugins.